**Q: My webhook handler and my self-hosted worker are on separate machines. I figured both boxes need the base URL and the signing key. Correct?**

No, each variable belongs to a different host in a self-hosted Claude Managed Agents (beta) deployment.

`ANTHROPIC_BASE_URL` goes on the worker host. It overrides the default API endpoint and is optional, so leave it unset if the default endpoint is what you want.

`ANTHROPIC_WEBHOOK_SIGNING_KEY` goes on the webhook handler host, where it is used to verify incoming webhook payloads.

```bash
# Worker host (optional)
export ANTHROPIC_BASE_URL="<endpoint>"

# Webhook handler host
export ANTHROPIC_WEBHOOK_SIGNING_KEY="<signing key>"
```

You set both values yourself.